**Q: Okay, so I finally have a filtered dataset from the bio-research plugin's QC skill and I'm a bit lost. What do people usually do with single-cell data after this point?**

The single-cell-rna-qc skill in Anthropic's knowledge-work-plugins repository lists five typical downstream steps once quality control on single-cell RNA-seq data is finished. They are ambient RNA correction, doublet detection, normalization, feature selection and dimensionality reduction, and clustering with cell type annotation. If the QC was run with the skill's `scripts/qc_analysis.py` pipeline, the output `<input_basename>_filtered.h5ad` is the clean, filtered dataset that the skill describes as ready for downstream analysis.